**Q: Default TTL on Claude Files API uploads?**

There isn't one. Expiry in the Claude Files API is opt-in, and you request it with the `expires_in_seconds` parameter when you upload. That gives two cases:

- Uploaded without `expires_in_seconds`: the file persists until it is deleted.
- Uploaded with `expires_in_seconds`: the file persists until it is deleted or until it expires.

A file you upload and forget, with no expiry, keeps sitting in storage. Removing it is an explicit call, shown here in TypeScript:

```typescript
await client.files.delete("file_011CNha8iCJcU1wXNR6q4V8w");
```

If you do set an expiry, don't treat it as a guaranteed-deletion control for data handling.